**Q: We have Legacy ZDR. My plan: create the workspace today, sort out storage next week, switch on EFS after. Problems?**

That order won't work. With a Legacy Zero Data Retention (ZDR) arrangement on Claude Platform on AWS, the Claude Console doesn't let you select the **Enterprise Frontier Safeguards** card for an existing workspace on **Legacy ZDR**, so the card has to be chosen at creation. Reverse your plan: add the bucket and confirm that it passes **Test setup**. Then create a new workspace, selecting the **Enterprise Frontier Safeguards** card and picking your bucket under both storage settings as you do. Enterprise Frontier Safeguards (EFS) is in beta.